Deciding what needs a person, what can wait, and when to check with that person first is the judgment that Anthropic credits for the helpfulness of its proactive agent app. Anthropic also built the agent to be resourceful. The model at the center of the design is Claude Opus 5.5, and the app designed around it is Claude Duet.